Adaeze has Claude editing endpoint files in the main repo and also in a worktree. Her check script sits at the repo root, and she needs it to examine the copy that was actually edited, wherever that copy lives.

Claude Academy's example Claude Code hook, `api-policy.sh`, shows a way to do it. A hook is a command that runs on matching actions, here after each edit. With the edited path stored in `$file`, the script first changes into the checkout that holds the file, and exits with code 2 if it can't. It then calls the check script from the project directory, passing the path relative to that checkout:

```bash
file=$(jq -er '.tool_input.file_path')
cd "${file%/claims-api/routes/*}" || exit 2      # the checkout that holds the file
"$CLAUDE_PROJECT_DIR"/scripts/check-endpoints.sh "${file#"$PWD"/}"
```

The script comes from `$CLAUDE_PROJECT_DIR`, while the file under inspection comes from the current checkout.